A dropdown in Hannah's admin dashboard needs options. She builds tools for a marketing agency, and account leads will use the menu to pick what level of access an automation account gets in a client's workspace. She wants to offer only values that the API will take.

Her dashboard calls the Claude API's Add Workspace To Service Account endpoint, `POST /v1/organizations/service_accounts/{service_account_id}/workspaces`. Its `workspace_role` body parameter has the type `NoBillingWorkspaceRole` and accepts four strings:

- `"workspace_admin"`
- `"workspace_developer"`
- `"workspace_restricted_developer"`
- `"workspace_user"`

Hannah lists exactly these. She leaves out `"workspace_billing"`, because service accounts cannot hold that role. The selected string goes into the body next to `workspace_id`, and the call uses an OAuth access token with the `org:admin` scope rather than an Admin API key.